**`/skill-creator`**

`/skill-creator` writes and audits skills, as described by the `single-agent-loop` skill in Anthropic's single-agent-loop-kit repository. It is a plugin, and this command installs it:

```
/plugin install skill-creator@claude-plugins-official
```

Skills matter in the kit because folding a subagent means turning it into a skill and tools that the main agent loads on demand. `/skill-creator` is one of six commands that the steps of `single-agent-loop` hand off to where they do the job better.